**Q: I assumed a background subagent in Claude Code would just die if it hit something needing my approval. And if I press Esc on the prompt, does that kill it?**

Neither happens. When a background subagent (one running concurrently while you continue working) reaches a tool call that needs permission, Claude Code shows the prompt in your main session and tells you which subagent is asking.

You then have two responses. Approve, and the subagent carries on with its task. Press Esc, and only that single tool call is denied; the subagent itself is not stopped. One caution applies when approving: a choice that lasts beyond that one call, such as a grant for the rest of the session, covers the whole session, including your main conversation.